A breakpoint that you never wrote can appear in a Claude API request after a web fetch finishes. Once a server tool (web search and code execution are other examples) returns its result, the API marks that result for caching and only then continues the agentic loop. This happens only in requests that contain one or more `cache_control` markers. The cached entry gets the default TTL of 5 minutes, even if your markers use a 1-hour TTL. This is the Claude API's automatic cache breakpoint on server tool results.